`/ip-legal:clearance` and `/ip-legal:fto-triage` are commands in the IP Counsel Plugin from Anthropic's claude-for-legal repository:

```
/ip-legal:clearance [mark]
/ip-legal:fto-triage [product / claim scope]
```

The clearance command takes a mark and runs first-pass trademark clearance, made up of a knockout and a confusion analysis, and an attorney still signs off. The FTO command runs freedom-to-operate triage, which concerns whether a product is blocked by someone else's patent, and surfaces blocking references for attorney review.